**My tutoring app adds a `role: "system"` message at turn ten that says to give hints only. I figured system messages were exempt from summarization. Are they?**

Not when they sit inside `messages`. With on-demand compaction on the Claude API (beta, header `compact-2026-09-04`), a mid-conversation `role: "system"` message within the summarized range is summarized along with everything else. Once the `compaction` block replaces it, its text instruction stops applying.

To keep the hints-only rule, state it again in a new `role: "system"` message placed right after your next new `user` turn. After the compaction block, the history continues like this:

```json
{"role": "user", "content": "Can we try problem 12?"},
{"role": "system", "content": "Give hints only, not full solutions."}
```

Leave that system message in your history on every later request.